**Routing each response to the right syntax check**

Ingrid, a QA engineer, evaluates a Claude API prompt with three Python syntax checks, which she currently calls by hand depending on the test. She wants one entry point that chooses for her.

Code-based grading uses a `grade_syntax` function that reads the `format` field of each test case and picks the matching validator:

```python
def grade_syntax(output, test_case):
    if test_case["format"] == "json":
        return validate_json(output)
    if test_case["format"] == "python":
        return validate_python(output)
    return validate_regex(output)
```

`validate_json` tries `json.loads`, `validate_python` tries `ast.parse`, and `validate_regex` tries `re.compile`. Each returns 10 if parsing succeeds and 0 if it fails. A format of `"json"` or `"python"` selects its own validator, and any other value falls through to `validate_regex`. A mistyped label in Ingrid's dataset would therefore be graded as a regex.